**I'm adding `storage.googleapis.com` as an allowed domain in Claude Tag so a web page's `POST` goes through. What do I fill in?**

A new entry is **Read-only**, so set these under **Advanced** before you click **Add**:

* **Methods**: select **Custom**, and choose `POST` and the other methods Claude needs on that host.
* **Paths**: `storage.googleapis.com` is a shared host, so fill in **Path patterns (optional)** with the start of each path Claude needs, as in `^/example-bucket/`.

The entry's limits apply even when the channel's environment allows the host. Remove the host from every covering connection and connector in the channel beforehand. On a shared host whose paths don't name your own bucket or project, path patterns can't stop Claude sending data to other Google customers' projects.